At the end of a long day, a grant writer has three conversations still open with funders and a budget section half finished. He knows that tomorrow he will waste time working out where he stopped.

The Unpaid Intern plugin for Claude includes a command for wrapping up:

```
/close
```

Its Claude marketplace listing says `/close` produces four things: a day log, live threads, unfinished work, and the first move next session. Applied to his evening, the day log records what happened, the live threads cover the funder conversations still in motion, and the unfinished work includes the budget section. The last item names the first thing to do when he next sits down, which answers his worry about losing his place overnight.